`claude-sonnet-5-6` is the model Anthropic recommends to developers affected by the November 30, 2026 retirement on Anthropic-operated platforms, and the Claude Sonnet 5.6 migration guide explains how to make the switch. That retirement had been announced with a deprecation notice on September 30, 2026. The model it removed was Claude Sonnet 4.5, with the API ID `claude-sonnet-4-5-20250929`.